**Keeping doubtful Claude tiers in a cost search**

The two possible mistakes in choosing Claude model tiers for an eval-driven cost search differ in price. A wrongly admitted tier is first probed at its least expensive cell, and a failure there prunes an entire effort column of the model × effort grid. A wrongly omitted tier gives no signal, and the on-fail extension trigger is the sole way to recover it. Uncertain tiers are therefore kept, which is the deliberate one-sidedness of the cost-plausibility screen.